The cell counting column set in the instrument-data-to-allotrope skill, from Anthropic's Bio-Research plugin, is the standard list of CSV columns for cell counting data flattened from hierarchical ASM JSON. It has ten columns, covering the sample, viable cell density, total count, viability, average cell diameter, and the analyst, time and instrument:

```
sample_id, viable_cell_density, viable_cell_density_unit, total_cell_count,
viability_percent, average_cell_diameter, average_cell_diameter_unit,
analyst, measurement_datetime, instrument_serial_number
```